**Q: My Claude agent unlocks a deploy tool once tests pass. I just push it onto the `tools` array, which is appending, so the cache survives, right?**

No. Adding an entry to `tools` is still an edit to `tools`, and it restarts the prompt cache that lets the Claude API bill the repeated prefix at the cache-read rate. On models that run the preserved-thinking check, it also invalidates the earlier thinking blocks.

The append-only way to change the tool set mid-conversation is a pair of block types: `tool_addition` and `tool_removal`. Use `tool_addition` to introduce the deploy tool and `tool_removal` to withdraw a tool, leaving `tools` fixed. They keep the cached prefix, but only on the models where they are available, so check yours first.